Sofia built the document server from the Claude Academy course "Building with the Claude API" and wants to see exactly what her reading tool hands back. So far she has been adding print statements and squinting at the terminal.

The MCP Inspector in the Python MCP SDK shows this directly. After a tool runs, the inspector displays the result, including any returned content or success messages. She launches it with `mcp dev mcp_server.py`, connects, selects `read_doc_contents`, enters the document ID "deposition.md" and runs it. The course's example result, pictured in version 1, shows "Success" followed by the document's text. The button she presses is "Execute Tool" in version 2, which `mcp dev` now starts (Node.js 22.19 or later needed); version 1 labeled it "Run Tool".